Process Discernment in the AI Fluency framework assesses how an AI approached a task. For explanations written by Claude, the AI Fluency Framework Foundations course from Claude Academy offers these questions: Does Claude follow logical reasoning in each explanation? Are there gaps in its analysis or thinking process? Does Claude make appropriate connections between concepts?